**Q: Some laptops are on older Claude Desktop builds. Does that matter for Auto mode on our gateway, or can it wait?**

It matters. Bring every device up to Claude Desktop 19.9903.1 or later. After Claude Code's built-in safety check ends on February 16, 2027, Auto mode turns on earlier versions can fail, with an error like this:

```
Auto mode needs a newer version of Claude Code
```

If your organization installs Claude Code on SSH hosts itself, update those hosts before you update the desktop app. Do the update before the check ends, along with the gateway changes that pass the model provider's review through.